**`model: {"id": ..., "effort": ...}` and the other accuracy levers (Claude Managed Agents, beta)**

The object form of an agent's `model` field sets effort next to the model ID:

```
model: {"id": ..., "effort": ...}
```

Raising effort above the model's default is one of three ways to improve a Managed Agent that answers one question at a time. The other two are supplying the documents and tools it needs, and instructing it in the `system` prompt to check its own work before replying. On Claude Fable 5.2 and Claude Mythos 5.2, effort above `high` is warranted only where a gain has been measured.